Incident detection and resolution was where Stripe hoped AI agents could cut response times, since downtime directly affects its customers' revenue. Scott MacVicar, who runs the company's developer infrastructure group, argued that work depending on a human is measured in minutes and work done by an agent in seconds, which he sees as a route beyond the 5.5 nines of reliability Stripe maintains. When Anthropic's customer case study was written, the toolkit his team was exploring for these specialized tools was Claude's agent SDK.